**Q: I administer Claude Code for an Enterprise organization and we set `forceLoginMethod`. Does it cover only people logging in from the terminal, or other routes too?**

It covers other routes as of Claude Code 2.1.212. Before that release, the Enterprise `forceLoginMethod` setting was enforced just for the terminal. Version 2.1.212 changed it to be enforced for four more kinds of login: the VS Code extension, the SDK, `setup-token` and `install-github-app`. The terminal remains covered, so the setting applies to terminal logins together with those four.